**Should my database migration skill open with a primer on what migrations are? It feels incomplete without one.**

Skip the primer. An Agent Skill doesn't need to teach general knowledge such as what a database migration does, how HTTP works or what a PDF is, because the agent already knows those things. Spend the space in `SKILL.md` on what the agent wouldn't know without your help: conventions specific to your project, procedures specific to your domain, edge cases that aren't obvious, and the particular tools or APIs it should use. For your skill, that means describing how migrations are done in your project and which tool runs them.